**Which tool looks up which kind of DataCamp content**

Looking up a course corresponds to the tool `get_course`, and looking up an exercise to `get_exercise`. Five other content types have a matching tool as well: blogs have `get_blog`, certifications have `get_certification`, cheat sheets have `get_cheat_sheet`, code-alongs have `get_code_along`, and competitions have `get_competition`. All seven appear in the tool list of the DataCamp plugin in the Claude marketplace.